**Q: Why does `claude_project_id` begin with `chan_` on some cloud sessions from the Claude Compliance API? Looks like a bug to me.**

It's a valid value. On a remote (cloud) session, `claude_project_id` is the ID of the claude.ai project the session belongs to, and it has two possible prefixes: `claude_proj_`, or `chan_` in the new projects experience. Sessions in the new projects experience have the `product_surface` value `claude_projects`.

In the session list, the field is `null` when the session isn't in a project. It can also be `null` for a session that remains after its project in the new projects experience was deleted. These endpoints are available only to Claude Enterprise organizations, and coverage of some products is in beta.